Having the eligibility list and the matching script in hand isn't enough to onboard a customer to Enterprise Frontier Safeguards (EFS). The platform's organization must also be set up to offer EFS. In addition, the calls need authorization from the right place and at the right level: the organization carrying the customers' traffic, with a role of Developer or higher. Claude Platform refers to this as the credential for onboarding calls.